FactSet AI-Ready Data is a Claude marketplace listing that gives Claude access to FactSet's financial data and analytics through 24 named tools. Six of them are `FactSet_GlobalPrices`, `FactSet_BondPrices`, `FactSet_Fundamentals`, `FactSet_EstimatesConsensus`, `FactSet_Metrics` and `FactSet_Macroeconomics`. Global prices, fundamental analysis and earnings estimates are also among the kinds of FactSet content that the listing's description says it brings into Claude.